A data team at a sports analytics firm has an AI agent that needs to install charting libraries and reach the team's MCP server for match statistics. The Java developer setting it up wants limited network access that still permits those two things.

Claude Managed Agents (beta) expresses this in the cloud environment's networking configuration. In the Anthropic Java SDK, limited networking is described by `BetaLimitedNetworkParams`, which is passed to `BetaCloudConfigParams.builder().networking(...)`. Its builder has a boolean option for each need:

```java
var config = BetaCloudConfigParams.builder()
    .networking(BetaLimitedNetworkParams.builder()
        .allowPackageManagers(true)
        .allowMcpServers(true)
        .build())
    .build();
```

`.allowPackageManagers(true)` allows package managers, which covers the library installs. `.allowMcpServers(true)` allows MCP servers, which covers the statistics connection. The finished config goes into `EnvironmentCreateParams.builder().config(...)`, and those params are passed to `client.beta().environments().create`.